`permissionMode: "plan"` is a Claude Agent SDK option that nudges Claude to ask before acting. It places Claude in a requirements-gathering frame, where asking clarifying questions comes naturally. The TypeScript AskUserQuestion HTML previews demo sets it among the `query()` options to help make Claude use the `AskUserQuestion` tool:

```ts
permissionMode: "plan",
```